**Q: Can I ask Claude how my Webflow site is doing? Visitors, popular pages, that sort of thing?**

You can. The Webflow plugin for Claude lets you ask about your site's traffic, its top pages and its engagement over time, and the answer comes back in the conversation. Questions such as "Which are my top pages?" or "How has engagement changed over time?" fall within that scope. The Webflow listing on the Claude marketplace calls this area "Analyze and measure" and places it beside three others: designing and building, managing content at scale, and adding motion. As with the rest of the plugin, the agent stays inside your workspace's existing permissions.